"Show me one complete request and I'll adapt it," says the developer of a bike-share dashboard, who wants an agent to do the same job every week without anyone pressing a button.

The request is CreateDeployment in Claude Managed Agents, a beta that uses the header `anthropic-beta: managed-agents-2026-04-01`. A deployment starts agent sessions on a timetable. This example body describes a recurring job:

```json
{
  "name": "Weekly compliance scan",
  "agent": "agent_abc123",
  "environment_id": "env_abc123",
  "async_tools": { "type": "enabled" },
  "initial_events": [
    { "type": "user.message", "content": [{ "type": "text", "text": "Run the weekly compliance scan." }] }
  ],
  "schedule": {
    "type": "cron",
    "expression": "0 20 * * 5",
    "timezone": "America/New_York"
  }
}
```

The developer swaps in a new `name`, real IDs for the required `agent` and `environment_id`, and a message about docking stations in `initial_events`. The `schedule` shown fires on Fridays at 20:00 in New York.